`list_enabled_zapier_actions` is an old Zapier MCP tool name that no longer corresponds to an existing tool. The build-connector skill's Zapier reference in Anthropic's Small Business plugin notes that Zapier's own tool descriptions sometimes still mention it. The reference says to use `inspect_zapier_actions` instead, which inspects the currently enabled apps and actions.